**Q: Amazon Bedrock, computer use, 400 error since bumping Claude Opus 5.5 to Claude Opus 5.6. Fix?**

A: The likely cause is the `computer_20251124` tool. Claude Opus 5.5 and Claude Sonnet 5.5 accept it on Amazon Bedrock, but Claude Opus 5.6 rejects it there with a 400 error and needs the computer use toolset. Make three changes:

1. Declare `computer_toolset_20260801`. The entry takes no `name` or display dimensions: `{"type": "computer_toolset_20260801"}`.
2. Drop the beta header that went with the earlier version.
3. Update your agent loop. Handle every `tool_use` block in a turn, read the action from each block's `name` rather than `input.action`, and echo `toolset_name` on the matching result.